Contractors who use a construction-estimating tool keep pasting one shared API key into every agent they build. The vendor's MCP server cannot tell which agent changed a bid.

Claude Managed Agents offers workload authorization grants for this, in beta on the Claude API and available by request. With them, an agent obtains an access token for the MCP server under its own identity. Anthropic sends the vendor's OAuth token endpoint a grant, which is a short-lived signed JSON Web Token (JWT) identifying the agent and the organization that runs it. The authorization server verifies that grant and answers with an access token.

The setup falls to the team that operates both the MCP server and its authorization server. That team updates its OAuth metadata, trusts each customer's issuer URL once, and checks every grant before issuing a token.